Preparing a query spec for the Google Analytics Data API, or running QA on a response from it, involves questions about whether dimensions and metrics are compatible and about aggregation, pagination and quota. A skill in the Claude marketplace validates those points and drafts report requests that are read-only. Part of the plugin Google Analytics Skills – Automations.app, it is named `ga4-data-api-report-planning`.